**How to review pending rollup rules in TRES Finance**

The tres-rollup-review skill, part of the TRES Finance plugin for Claude Code, has a standalone mode, Mode B, for reviewing a rule someone submitted or rules waiting in pending status. A rollup rule selects the sub-transactions to be rolled up.

1. **Confirm the connector.** The skill requires the TRES Finance MCP connector, and every GraphQL call goes through its `execute` tool. Variable keys and nested input fields must be camelCase, never snake_case.

2. **Ask for the review.** Requests such as "check my pending rollup rules", "review this rollup rule" or "validate my rollup rule" are meant to trigger the skill.

3. **Fetch the pending rules.** The skill uses this query:

```graphql
query PendingRollupRules {
  subTransactionRollupRule(status: "Pending", limit: 50) {
    totalCount
    results { id name interval startDate endDate status rule createdBy createdAt }
  }
}
```

The status value is title-case: `"Pending"`, `"Active"` or `"Disabled"`.

4. **Stop if there is nothing to review.** When `totalCount` is 0, the skill tells Claude to say "No pending rollup requests in this org" and go no further.

5. **Mind the casing of the returned rule.** The rule JSON as stored or returned is snake_case, which differs from the camelCase required for input.

6. **Drop sentinel dates.** If `startDate` is `"0001-01-01"` or `endDate` is `"9999-12-31"`, omit that bound instead of passing it, because the sentinel may not parse. The skill regards unbounded dates as normal and preferred, so they are not reported as a finding.

7. **Report.** Each rule is reviewed, and the output is a per-rule findings summary.